**Q: As I remember it, an untracked `.claude/settings.local.json` approves MCP servers in any folder, trusted or not. Did I imagine that?**

You're remembering older behavior. Before v2.1.207, Claude Code applied approvals for `.mcp.json` servers from an untracked `.claude/settings.local.json` even in a folder you had never trusted.

From v2.1.207, Claude Code runs git to check whether that file is tracked, and it does so only in a trusted folder. In a never-trusted folder, the approvals take effect after you run `claude` there and accept the workspace trust dialog. The wait doesn't apply in your configuration home, meaning your home directory or a directory whose `.claude` you've set as `CLAUDE_CONFIG_DIR`.